# Troubleshooting: no todo activity in the Agent SDK message stream

**Symptom.** An application built on the Claude Agent SDK watches for Claude's todo list, but no `TaskCreate` or `TaskUpdate` calls ever show up.

**Cause 1: the model doesn't get the tools by default.** In Claude Code v2.1.268 and later, which the TypeScript Agent SDK bundles from v0.3.268, the task-tracking tools (`TodoWrite`, `TaskCreate`, `TaskGet`, `TaskUpdate`, `TaskList`) are on by default only for Claude Opus 4.7, Claude Sonnet 4.6, Claude Haiku 4.5 and earlier models. Any other model, or a model ID that Claude Code doesn't recognize, produces no `tool_use` blocks for them until the session is opted in. One fix is an environment variable:

```typescript
options: { env: { ...process.env, CLAUDE_CODE_ENABLE_TODO_TOOLS: "1" } }
```

```python
options=ClaudeAgentOptions(env={"CLAUDE_CODE_ENABLE_TODO_TOOLS": "1"})
```

The TypeScript form spreads `process.env` because `env` there replaces the subprocess environment, and inherited variables would otherwise be lost. Python merges `env` on top of the inherited environment, so the single entry is sufficient.

**Cause 2: a different Claude Code binary is running.** The Agent SDK applies these defaults through the Claude Code binary that it bundles. When `pathToClaudeCodeExecutable` (TypeScript) or `cli_path` (Python) points at your own install, the session gets whichever tools that install provides, under that install's defaults. Check which tools are available in the running session to see the exact set.

**Cause 3: the code listens to the wrong messages.** `SDKTaskNotificationMessage` (TypeScript) and `TaskNotificationMessage` (Python) are task system messages. They report background tasks, such as backgrounded commands and subagents. Todo changes are `tool_use` blocks in the assistant messages, so the handler needs to inspect the content of those messages.